**Extra headers on Claude Code requests, and the two that can vanish**

A gateway operator may notice headers on Claude Code traffic that aren't part of Claude Code's own list. Developers can supply such headers themselves, and they then show up on API requests. Two names are treated specially: if the developer uses company sign-in, a self-supplied `x-api-key` or `Authorization` header is discarded by Claude Code and never reaches the gateway. Developers define these additions through `ANTHROPIC_CUSTOM_HEADERS`.